**Preventing layout problems in brand assets**

Overlapping elements, artwork that runs past the bleed area, text outside the safe margins and a crowded QR code are layout issues that lead to extra revision rounds. Naming each of them in the very first prompt leads Claude to check its design carefully on the initial attempt, so fewer corrections follow. These upfront checks are called audit instructions.